**What's already installed in a cloud sandbox?**

*Quick one. Claude Managed Agents, `type: cloud`, nothing added by me.*

Three kinds of software come preinstalled: common language runtimes, databases and command-line tools. A cloud sandbox is the isolated Linux container that each session gets from its environment, and it includes that software without any setup on your part. The Cloud sandbox reference has the full list, so check it for the specific runtime or utility you need. For anything missing, the environment's `packages` field installs packages before the agent uses the sandbox. With `limited` networking, specifying `packages` also requires `allow_package_managers` set to `true`, or the API rejects the request with a 400 error. Managed Agents is in beta.